**When a permission answer is treated as a denial**

An oversized permission answer can be read as a denial by the TypeScript Claude Agent SDK. The threshold, introduced in release 0.3.295, was more than 4,096 updates, rules and directories. Release 0.3.296 parsed answers arriving after a restart like live ones, so they met the same threshold, and a list that was malformed was disregarded entirely instead of in part. The field being counted and checked is `updatedPermissions`.